Ethereum, Arbitrum, Base, Polygon, Optimism and 35+ more networks fall under the EVM (Ethereum Virtual Machine) protocol, while Osmosis, Pocket, Akash and 10+ more fall under Cosmos. Adding Solana, Sui, Near and Tron brings the count to six protocols. Those six are the ones supported by BlockchainQuery, a plugin in the Claude marketplace that gives Claude real-time blockchain data through Pocket Network's decentralized gateway.